Whether the question concerns who sent the traffic or how it was served, a Claude Console organization can slice its Claude API token usage seven ways. API key and workspace are two of them. Model, service tier, context window, data residency and speed make up the other five. Any of the seven can act as a filter, and any can be used to group results. These options are part of `/v1/organizations/usage_report/messages`, the usage endpoint within the legacy Usage and Cost API.